**Q: How do I tie a skill usage row back to the plugin that delivered it? And does a null mean the skill has no plugin?**

Look at `plugin_id` on each row from the Claude API's Get Skill Usage endpoint, `GET /v1/organizations/analytics/skills`. It holds the ID of the plugin the skill came from, in the form the Plugins API returns, so you can match it against Plugins API results. A null doesn't prove that no plugin was involved. The field is null when the originating plugin isn't known, and it is also null for Anthropic's plugins. To call the endpoint, your organization must be on a Claude Enterprise plan and your API key must have the `read:analytics` scope.